**Connectors, Limits, and Appearance pages**

Three pages of the Enterprise Admin Console for Claude Desktop 3P, found under **Organization settings > Desktop 3P**, have these main settings:

- **Connectors**: managed MCP servers, built-in connectors, users' own MCP servers, and desktop extensions
- **Limits**: a per-user token limit and its window, and automatic deletion of idle sessions
- **Appearance**: the banner, end-user attribution, feature announcements, and deprecation warnings